A restaurant group's operations director has ten minutes before a staffing meeting. He needs to know which positions are open, how far applicants have come, and the background of one person whom a kitchen manager keeps mentioning.

With the Teamtailor plugin for Claude, he can get all three answers in a conversation. The plugin, which connects Claude to a user's Teamtailor recruitment data, lets him ask about his open jobs. It also shows how candidates move through each stage of the recruitment pipeline, the sequence of steps an application passes through. For the individual applicant, he can ask for a quick summary, and the plugin's listing names three things such a summary can cover: the candidate's profile, their application and their activity history. He could begin with "Which jobs are actively hiring right now?" and narrow his questions from there.